**How to run an effort sweep with the Claude Python SDK**

An effort sweep sends one prompt to Claude at each effort level (the setting that governs how many tokens Claude spends on a response) and records the cost in tokens and seconds. The Python program below does this against Claude Opus 5.6 through the Messages API.

```python
client = anthropic.Anthropic()

prompt = (
    "A team of 6 engineers runs a monolith with 40 deploys a "
    "week. Should they split it into microservices? Give a "
    "recommendation in under 200 words."
)

for effort in ("low", "medium", "high", "xhigh", "max"):
    started = time.monotonic()
    response = client.messages.create(
        model="claude-opus-5-6",
        max_tokens=16000,
        output_config={"effort": effort},
        messages=[{"role": "user", "content": prompt}],
    )
    seconds = time.monotonic() - started
    details = response.usage.output_tokens_details
    thinking = details.thinking_tokens if details else 0
    output = response.usage.output_tokens
    print(f"{effort}: {output} output, {thinking} thinking, {seconds:.1f}s")
```

1. Swap the sample prompt for requests that your application really receives.
2. Trim the tuple of levels to match your model. Level support varies between Claude models, so delete any entry your model lacks; `xhigh` and `max` are the two to check against the Effort documentation.
3. Leave everything except `effort` fixed across calls. The model, `max_tokens` and messages stay the same so that the level is the only variable.
4. Read the counts from the usage object. Output tokens are in `response.usage.output_tokens`, and thinking tokens are in `response.usage.output_tokens_details.thinking_tokens`. The `if details else 0` expression reports zero when the details object is absent.
5. Take the elapsed time from the two `time.monotonic()` readings around each call.
6. Read the replies themselves before picking a level, since the printed line covers only tokens and time.